Users of Ravi's internal coding assistant keep asking for a Stop button. When the agent heads the wrong way, their only option now is to kill the whole process. Ravi built it on the standalone `query()` function of the Claude Agent SDK for Python, which does not support interrupts.

`ClaudeSDKClient`, the SDK's class for ongoing conversations, does. Its async `interrupt()` method takes no arguments and sends an interrupt signal. The method works only in streaming mode, which is the mode the client's own `query()` method uses to send requests. Ravi moves the assistant to the client class and connects the button to a handler:

```python
from claude_agent_sdk import ClaudeSDKClient


async def on_stop_clicked(client: ClaudeSDKClient):
    await client.interrupt()
```